**Q: The vendor's terms say AI outputs are final, but our policy requires human review for some use cases. My read is that we add the human step on our side instead of fighting over the clause. Right?**

Yes, that matches the approach in the `/vendor-ai-review` skill from Anthropic's ai-governance-legal plugin (claude-for-legal repository). Its AI policy consistency check names this as a common conflict: the company's AI policy requires human review for certain use cases, and the vendor's terms say AI outputs are final. The skill's resolution reads, "Workflow needs to impose the human step, not the vendor terms." Your own process supplies the human reviewer. Claude is still told to flag the mismatch in the review.